Kenji builds internal tools for a bike rental company. The support agents spend their day in the Zoom desktop application, and he wants to give them a small app there that reacts to the customer conversation they are handling. He is unsure whether the website embed scripts are the right foundation.

According to the `contact-center/web` skill in the partner-built Zoom plugin for Claude (in Anthropic's knowledge-work-plugins repository), they belong to a different mode. A Contact Center App running in the Zoom client uses the Zoom Apps SDK engagement APIs and events. The `zoomCampaignSdk` pattern is listed for external website embeds, and the iframe with `postMessage` is listed for Smart Embed. For the in-client app APIs and auth flows themselves, the skill sends the reader on to the plugin's `zoom-apps-sdk` skill at `../../zoom-apps-sdk/SKILL.md`, which is where Kenji would continue.